A construction coordinator named Tobias spends his mornings clicking through menus to check jobs, to-do items, key delivery dates and the hours his crew has logged. He wonders whether he could simply ask about these things in ordinary sentences.

Since his company tracks its work in Zoho Projects, the Zoho Projects MCP connector fits his question. An MCP connector exposes a service to an AI assistant as tools the assistant can call. According to its listing in the Claude marketplace, this connector enables AI assistants to interact with four kinds of records using natural language: projects, tasks, milestones and timesheets.

Those four match what Tobias checks each morning. His jobs are projects, his to-do items are tasks, his delivery dates are milestones and his crew's hours are timesheets. He adds the connector from the listing with "Add to Claude".